**Walkthrough: How a Safety Audit Moves Through AES's AI Auditor**

AES, a global energy company, developed an auditing system with Claude on Google Cloud to automate its internal safety audit process. The system is multi-agent: the work is divided among AI agents arranged in three layers, each with its own job. Anthropic's AES case study describes the layers in the following order.

**Layer 1: document processing.** Agents in this layer analyze the audit documents and create tasks from them. The system as a whole can process hundreds of pages of safety documentation.

**Layer 2: task breakdown.** Some audit tasks are complex, and the agents in the second layer simplify them.

**Layer 3: report generation.** The final group of agents compiles the results and produces the finished audit report.

Taken together, the three layers let the system read the documentation, evaluate compliance, and generate comprehensive audit reports.

Two properties of Claude mattered to this design, according to the case study, which does not identify the model version. Precise instruction following was essential for the multi-agent framework. Support for higher volumes of API calls allowed the agents to be better synchronized. AES relies on Google Cloud's infrastructure to deploy and scale the system.

The output arrives in about an hour, whereas the same kind of report used to take two weeks. Anthropic's case study puts this at a 99% reduction in audit time and says it lets AES check safety more often and more thoroughly as its portfolio of renewable energy assets expands.